**Glossary: request settings and fields for streaming Claude tools and thinking**

These terms belong to streamed requests on the Claude Messages API. Code is for the Anthropic Python SDK.

**`tools`.** The list in which a request declares what Claude can call. An entry for a weather lookup has a name, a description and an input schema:

```python
tools = [
    {
        "name": "get_weather",
        "description": "Get the current weather in a given location",
        "input_schema": {
            "type": "object",
            "properties": {
                "location": {
                    "type": "string",
                    "description": "The city and state, e.g. San Francisco, CA",
                }
            },
            "required": ["location"],
        },
    }
]
```

**`input_schema`.** The description of a tool's arguments. In this entry it is an object with one required string, `location`.

**`eager_input_streaming`.** The setting that enables fine-grained streaming for a tool's parameter values. You enable it on individual tools. By default, the API holds each `input` key and value until it is complete and then emits it in chunks.

**`thinking_delta`.** A delta type that carries text for a thinking block's `thinking` field. The field is an empty string in `content_block_start` and grows from these events.

**`signature_delta`.** A delta type that delivers the thinking block's signature, sent just before that block's `content_block_stop`. Like `thinking`, the `signature` field is blank when the block opens. The API uses it to verify the integrity of the block.

**`index`.** The number on each content block event that says which block of the message the event belongs to.